**Keeping plugin eval scores comparable when models change**

A score drop in CI may come from a new model and not from the plugin. Two models take part in a Claude Code plugin eval: the agent being tested and the judge behind `llm` and `baseline` graders (pass/fail checks decided by a model). Left unpinned, the agent's model comes from the case's `model`, else `ANTHROPIC_MODEL` if set, else Claude Code's default, while the judge is the background-task model. Fix both on the `claude plugin eval` command line (Claude Code v2.1.269 or later) with `--model` and `--judge-model`, for example `--model claude-sonnet-5 --judge-model claude-haiku-4-5`.